Tests passed for a tabletop-campaign writer as long as every fixture was a cut-off response. The first fixture in which Claude Opus 5.5 completed the adventure broke the helper that reads the continuation token.

The helper assumed a field that isn't always there. In Resumable Messages (beta header `resumption-2026-10-08`), a paused response puts its token in `stop_details.resumption`. At a stop such as `end_turn` or `tool_use`, `stop_details` has no `resumption` field at all. In the Python SDK, read it only for the stop types that can pause:

```python
resumption = None
if details := response.stop_details:
    match details.type:
        case "max_tokens" | "server_timeout" | "pause_turn":
            resumption = details.resumption

can_resume = bool(resumption and resumption.type == "available")
```

When `can_resume` is false, the application stops resuming and checks `stop_reason` next.